# Decision guide: claude.ai organization settings, Claude Code managed settings, or both

This guide is for someone on a Team or Enterprise plan who needs to get an organization-built plugin to colleagues. Organization settings on claude.ai place the plugin on members' accounts. Claude Code managed settings have Claude Code install it on developers' machines. Start from where people work.

**Everyone works in chat or Cowork.** Use organization settings on claude.ai. Both surfaces use the plugin from the member's account.

**Developers use Claude Code in a terminal and sign in with their claude.ai account.** Organization settings can cover them as well. A plugin on an account arrives in Claude Code as a synced plugin, both in Cowork and in terminal sessions where the member signs in with that claude.ai account on Claude Code v2.1.273 or later.

**Developers' terminal sessions don't sync from a claude.ai account.** The account route misses these sessions. Use managed settings, which reach Claude Code on every machine that receives them.

**The audience is mixed.** When the plugin is meant for people in chat and Cowork and also for developers whose Claude Code sessions don't sync, set up both routes.

| Audience | Route |
| :- | :- |
| Chat and Cowork users | Organization settings on claude.ai |
| Terminal sessions signed in with a claude.ai account, v2.1.273 or later | Organization settings on claude.ai, through sync |
| Terminal sessions that don't sync from a claude.ai account | Claude Code managed settings |
| Chat and Cowork users plus developers who don't sync | Both |